When Common Room has little to say about a target, or the user wants outside hooks, personalization can come from public news. The hooks to favor are less than two weeks old and point to change: growth, a new role, a new product or a new market. Claude is directed to search `"[company name]" funding OR acquisition OR launch OR announcement` over the last 30 days, and also `"[contact full name]" "[company name]"`. Strong Common Room signals make the search unnecessary. This rule is step 2 of compose-outreach, a skill in the partner-built Common Room plugin.